$1.02 versus $0.56: those were the run costs of an issue-triage agent with 502 tools in Anthropic's measurement on an earlier Claude model. The higher figure came from loading all definitions, a cost that climbed from $0.55 as the catalog grew. Correctness did not separate the two runs, since accuracy was comparable and no wrong tool was ever called, so at that catalog size the penalty was purely financial. The flat, lower figure came from marking the extra tools `defer_loading` and reaching them through tool search on the Claude API.